**Q: Walk me through what the TRES Finance plugin has Claude do if I say "change the cost basis method to LIFO."**

The plugin's tres-settings-management skill gives Claude five steps for that request. It starts by querying the current method:

```graphql
admin { organizationSettings { costBasisStrategy } }
```

Next it shows the current and new values, for example "Current: FIFO → New: LIFO". The third step is a warning: "Changing the cost basis method will trigger recalculation. This affects all historical gain/loss calculations." Claude is then told to ask for your approval and, only after you give it, to execute the change:

```graphql
setOrganizationSettings(costBasisStrategy: LIFO)
```